**`handoff_request` in the Pitch Agent template**

A `handoff_request` is what the orchestrator, the coordinating agent of the Pitch Agent managed-agent template in Anthropic's anthropics/financial-services repository, emits to pass work onward. To rebuild the model after a thesis change, it emits one for `model-builder`. The request is then routed as a new steering event (an instruction that directs an agent) by `scripts/orchestrate.py` or by the deployer's own workflow engine. The `scripts/orchestrate.py` script shows the allowlist and payload-validation pattern for such handoffs.